Claude Opus 5 has thinking, Claude's internal reasoning, on by default in the Claude API. Leaving `Thinking` unset in the Anthropic Go SDK's `anthropic.MessageNewParams` runs adaptive thinking, the mode where Claude decides when and how much to think. Sending the adaptive union explicitly is equivalent:

```go
adaptive := anthropic.ThinkingConfigAdaptiveParam{Display: anthropic.ThinkingConfigAdaptiveDisplaySummarized}
thinking := anthropic.ThinkingConfigParamUnion{OfAdaptive: &adaptive}
```

This differs from Opus 4.8 and Opus 4.7, where leaving the field unset meant no thinking.